A woman who plans to open a bakery in a Maryland town wants one place to learn about her neighborhood and the money available to small ventures there, without paying for a consultant or a subscription. Maryland Community Compass fits that need. It is the State of Maryland's free neighborhood development data platform, and it brings data insights, funding resources, and support together in one place, with the aim of fostering thriving businesses and communities across the state. The platform has a listing in the Claude marketplace, at claude.com/marketplace/plugins/maryland-compass, where an "Add to Claude" link adds it to Claude. Once it is added, Claude can draw on the platform's tools to answer questions about any Maryland address, parcel, or geography, which includes the storefront she has in mind.